**Q: My team already works in Python. I assume `build-mcp-server` will let us stay there rather than push us to TypeScript?**

That's right. The `build-mcp-server` skill, from the mcp-server-dev plugin in anthropics/claude-plugins-official, tells Claude to go with the language or stack a user already has in mind. Its reason is that the two frameworks it recommends produce identical MCP wire protocol, meaning the messages exchanged between server and client are the same.

Those two frameworks are the official TypeScript SDK (`@modelcontextprotocol/sdk`) and FastMCP 3.x (`fastmcp` on PyPI) for Python. The TypeScript SDK is the skill's default choice, but an existing preference takes priority, and the skill's recommendation for a Python team is FastMCP 3.x.